A self-hosted session stalls when its agent uses a server-default toolset, since that set contains tools the worker does not own. Anthropic's claude-quickstarts self-hosted Docker demo avoids this by matching the agent's tools to what `ant beta:worker run`, the entrypoint of its per-session containers, actually serves. The agent file `agents/sandbox-demo.md` does so with the line `tools: [{type: agent_toolset_20260401}]`, which pins the toolset named `agent_toolset_20260401`.